**I'm new to Claude and want control over how much it reasons. What are my options if I call it through my Google Cloud project?**

On Claude Models on Google Cloud (Anthropic managed), where Anthropic runs the Claude API and Google Cloud handles access and billing, the features to look up are called thinking and effort. The supported thinking features are adaptive thinking, extended thinking, interleaved thinking and preserved thinking. Turning off thinking is supported as well, and so is effort.

Four related features are offered in beta: progress updates for thinking, thinking titles, per-message effort and task budgets.

Availability on the offering doesn't tell you which models support each feature. Before choosing a model, read **Availability** on the page for the specific feature you want.